Moving an application to a different platform can turn working requests into 400 errors reading `fallbacks: Extra inputs are not permitted`. One cause is that the new platform doesn't take the `fallbacks` field, in which case client-side fallback is the replacement. Retrying refused requests on the server is offered, in beta, on the Claude API and on Claude Models on Google Cloud (Anthropic managed). That feature is called server-side fallback, and requests enable it with the `server-side-fallback-2026-07-01` beta header.